**Where to check service status during an overload retry in Claude Code**

If the usual spinner tip vanishes while Claude Code retries a request, that is expected as of v2.1.198. When the failure is a 529 overload and Claude Code has revealed that reason, look at the line beneath the countdown, which tells you where to check service status. Users who connect through a provider or gateway see the host named in the message. Users on the Anthropic API see `status.claude.com`.